A small studio that produces online panel shows wants its Zoom App to have a control that replaces gallery view with a full-screen custom layout. The front-end designer doesn't want that control to appear in places where it can't do anything.

Taking over the video rendering is done through the Layers API of the Zoom Apps SDK, which isn't offered in every running context (the surface where the app is loaded); `inMainClient`, for instance, has no Layers APIs. The zoom-apps-sdk skill of the partner-built Zoom plugin for Claude, in anthropics/knowledge-work-plugins, gives the signal to look for: the Layers API is available when `supportedApis`, returned by `zoomSdk.getSupportedJsApis()`, includes `'runRenderingContext'`. The example in its running-contexts guide guards the button this way:

```javascript
const { supportedApis } = await zoomSdk.getSupportedJsApis();

if (supportedApis.includes('runRenderingContext')) {
  // Layers API is available
  showLayersButton();
}
```

The button appears only when that name is in the list.